The `run_tools_eagerly` option in the Claude SDKs, also spelled `runToolsEagerly`, allows a tool call that is complete to execute before the stop. As a result, the tool may already have run by the time `stop_reason` is known. This departs from the usual rule for Claude API tool use, which is to run tools only at `stop_reason: "tool_use"` and, on a stream, only after `message_stop`. It matters on Claude Opus 5.6 and Claude Sonnet 5.6, where tool calls in a `schema_enforcement_failed` response must not run.